**Checking frontmatter after fetching `SKILL.md`**

*The digest passed. Anything left to check before loading an MCP skill? What about skills with `"resources": "dynamic"`, which have no digests?*

One more check applies to both cases. Under SEP-2640, the MCP Skills Extension proposal (created 2026-04-23, status Final), after fetching a `SKILL.md` for which it holds an entry from `skills/list` or `skills/get`, a host MUST parse the file's YAML frontmatter and compare it field-by-field with the entry's `frontmatter` object. This holds when `resources` is an array (digest-verified) and when it is `"dynamic"` (generated content, unverifiable). Any discrepancy MUST be treated as a verification failure equivalent to a digest mismatch, and the skill MUST NOT be loaded. The check ensures that the model actually receives what the user approved from the listing.